**Keeping the git status snapshot in a non-interactive Claude Code run**

When a `-p` run of Claude Code lacks the git status snapshot although `includeGitInstructions` is `true`, check whether the system prompt was replaced. Replacement happens when you pass `--system-prompt` or `--system-prompt-file`, and also when `--agent` or the `agent` setting selects a custom agent carrying its own prompt. The snapshot is the summary of branches, status, and recent commits read at conversation start. Outside bare mode, the fix is to add to the prompt instead of swapping it: run with no custom agent and use `--append-system-prompt`.